A command-line tool for auditing website links drives a Claude Managed Agents (beta) session. It usually exits cleanly, but some nights it hangs after the session goes idle, and the developer wonders when it is meant to stop.

The agent uses dynamic workflow runs, multi-piece jobs that it starts inside the session. A loop that follows them has two exits: an idle with `end_turn` when no run is open, and session termination. These Python SDK branches of a `match event.type` statement show both, with `open_runs` holding the IDs of open runs:

```python
case "session.status_idle":
    if not open_runs and event.stop_reason.type == "end_turn":
        break
case "session.status_terminated":
    break
```

Every other idle leaves the loop waiting. The developer's own code must handle `budget_reached`, where the session is paused at its budget, and `retries_exhausted`, where the agent gave up on an error. Without those handlers, the tool can wait indefinitely.